A support ticket at a retail chain's head office reads, "Claude wouldn't let me in sometime this morning." The buyer who filed it closed the error without noting the text. Amara, on the service desk, needs the time of the attempt and the actual error.

The company uses Claude Desktop on 3P with sign-in through the OS identity broker, the operating system's built-in component for Microsoft Entra ID sign-in. The app's own log answers both of Amara's questions: it records when a brokered sign-in was attempted and which error the attempt returned.

That log is separate from the broker's diagnostic log, which is written outside the app. For the broker's side, Amara checks Event Viewer on Windows, under **Applications and Services Logs → Microsoft → Windows → AAD → Operational**, or the unified log on macOS, where Intune Company Portal writes its entries.